**Q: Setting up Claude for sales. We're an Outlook shop. What do I connect, and in what order?**

Start with calendar and email, and add your CRM after that. Because your team uses Outlook, connect Microsoft 365, which covers both email and calendar. Your order is therefore Microsoft 365 first and the CRM second. Each of these is a connector, a link that lets Claude search a tool and take actions in it on your behalf. Teams that don't use Outlook follow the same sequence with their own calendar and email tools. You can also browse all the sales connectors to see which other tools are available.